**Download file content: images created on or after December 15, 2026**

The Claude Compliance API endpoint `GET /v1/compliance/apps/chats/files/{claude_file_id}/content` returns the original file for an image created on or after December 15, 2026 (UTC). The image keeps its own format, and any embedded metadata it carries, such as location or Content Credentials, comes with it. One exception applies: if the original of such an image is unavailable, the download is usually a JPEG copy, which may be resized and lacks that metadata.